Splitting one Claude turn across Messages API requests creates a gap between them, and under zero data retention (ZDR) that gap brings no added retention. The reason is who keeps the resumption token: the developer does. The feature behind this, Resumable Messages (beta, select models), qualifies for ZDR. An organization still has to account for the data retention requirements of the model it picks, and ZDR eligibility doesn't reach Message Batches or message threads.